Suppose a researcher uses generative AI in scientific work and would like free credits for calling Claude through the API. The step to take is filling out an online form that describes two things: the team doing the work and the research project itself. Completing it does not guarantee credits, since Anthropic evaluates each entry before approving any. That form is the entry point to Anthropic's AI for Science Program.